One jar file runs a parcel-tracking helper in two places: on a staging server where operations staff set environment variables, and on a laptop where the developer pastes in a token by hand. Neither machine has AWS keys. Anthropic's Java SDK covers both cases with a bearer token, which replaces AWS credentials on Amazon Bedrock's `bedrock-runtime` endpoint.

On the server, set `AWS_BEARER_TOKEN_BEDROCK` and let the backend read the environment. On the laptop, hand the token and region to the backend builder.

```java
// Token comes from AWS_BEARER_TOKEN_BEDROCK
AnthropicClient client = AnthropicOkHttpClient.builder()
    .backend(BedrockBackend.fromEnv())
    .build();

// Token passed in code
client = AnthropicOkHttpClient.builder()
    .backend(BedrockBackend.builder()
        .apiKey("your-bearer-token")
        .region(Region.US_WEST_2)
        .build())
    .build();
```

Models numbered 4.6 or lower don't support API version `2026-10-21` on Bedrock, and the latest SDK sends that version by default. For those models, pin the SDK to a version from before that default, or requests can return a 400 error.